Subject, Audience and Scope are the three federation-rule fields to fill in for Anthropic's MCP tunnel Helm chart (Claude Platform, research preview, programmatic access). For release `mcp-tunnel` in namespace `mcp-tunnel`, they are:

- Subject: `system:serviceaccount:mcp-tunnel:mcp-tunnel-setup`
- Audience: `api.anthropic.com`
- Scope: `workspace:manage_tunnels`

The setup ServiceAccount's name follows Helm's `fullname` convention. If your release is called anything else, confirm the name before you create the rule:

```bash
helm template <release> ... | grep -A2 'kind: ServiceAccount'
```